# Change request: pause the Compliance API for a weekend

**Proposal.** An organization admin wants to turn off the **Compliance API** toggle in Claude Console on Friday evening and turn it on again Monday morning, while the script that reads the Activity Feed (the log of organization events) is being rewritten.

**Is the change possible?** Yes, for this organization. It is a standalone Claude Console organization without Enterprise Frontier Safeguards, which is the case in which an organization admin can switch the toggle off.

**Effect on existing history.** None. Events recorded up to Friday evening are not deleted, and recording resumes when the Compliance API is turned back on.

**Effect on the weekend itself.** Ordinary activity between the two changes is not recorded, and it can't be recovered later. Re-enabling on Monday does not fill in Saturday and Sunday.

**What still gets written.** Two kinds of event are exceptions to the pause:

- The disable is recorded as an `org_compliance_api_settings_updated` activity, even though other activity is not recorded while the API is off.
- Access Transparency events continue to be recorded for an organization enrolled in Access Transparency.

**Traceability.** The Monday re-enable produces an `org_compliance_api_settings_updated` activity as well. The feed will therefore show who changed the setting on each occasion and at what time.

**Reviewer's decision.** Declined. The rewrite concerns the script that reads events, while the toggle controls whether events are recorded at all. Stopping the script for the weekend achieves the pause the admin wants, and leaving the toggle on avoids an unrecoverable gap.